**Q: Once the books are closed, will Claude bury me in suggestions for what to do next?**

The close-month skill in Anthropic's Small Business plugin sets a firm cap on this. After a run, Claude is told to give a single line saying that the month is closed, the forecast is refreshed and the packet is published. It then offers the one next step that is most relevant, with no more than two others beside it. That makes three offers at most. The skill adds a second rule: an offer that the owner has already declined in the same session is never repeated.